# Decision guide: adapting the cwc-long-running-agents config

These questions help decide what to change after copying the example Claude Code hooks from Anthropic's repository anthropics/cwc-long-running-agents into a project. Several concern the verify gate, `verify-gate.sh`, the hook that guards a file of test results.

**Do the hooks appear to be doing nothing?**
Check for `python3`. JSON parsing in the hooks goes through python3, and in its absence they silently no-op. The other two requirements are `bash` and `git`.

**Does the project need a results file with a different name?**
The gate uses `test-results.json` by default. Set `RESULTS_FILE` to override the name. Creating the file is the user's job in either case.

**Must the results follow a particular schema?**
No. The file may be shaped however the project prefers. The hook checks only that the file exists and that the agent opened evidence before touching it.

**Is session-level evidence strict enough?**
As shipped, the gate counts evidence per session: any screenshot that is opened unlocks one write. If each test needs its own proof, the config's README suggests extending the companion hook `track-read.sh` to record which test ID a screenshot belongs to, then making `verify-gate.sh` match on that ID.

**Will the agent run unattended over multiple sessions?**
If so, the README recommends adding something to drive the repetition. One choice is the `ralph-loop` plugin from anthropics/claude-plugins-official. The alternative is a wrapper script that loops over this command:

```bash
claude -p "continue from PROGRESS.md"
```